The `/model` command is worth checking before you start a large dynamic workflow in Claude Code, particularly if you habitually switch to a smaller model for routine work, because workflow agents with no other assigned model run on the session's model. A second lever on model cost is the task description itself: ask Claude there to use a smaller model for any stage that doesn't need the strongest one.